**Is the client class named `Anthropic` in every Claude SDK?**

*I wrote `new Anthropic()` in TypeScript and assumed Java and C# match.*

They don't match. The client, the object you send Claude requests through, is created differently in each Anthropic SDK:

| Language | Creating the client |
| --- | --- |
| Python | `anthropic.Anthropic()` |
| TypeScript | `new Anthropic()` |
| C# | `new AnthropicClient()` |
| Go | `anthropic.NewClient()` |
| Java | `AnthropicOkHttpClient.fromEnv()` |
| PHP | `new Client()`, from `Anthropic\Client` |
| Ruby | `Anthropic::Client.new` |

Only Python and TypeScript call the class `Anthropic`. For your two ports, C# needs `new AnthropicClient()`, and Java calls `fromEnv()` on `AnthropicOkHttpClient`, imported from `com.anthropic.client.okhttp`.